**Per-person chargeback run at end of day**

*Hey, I'd like to send each team its spend every evening by summing `user_cost_report` from the Claude Enterprise Analytics API. Will that include everything up to that moment?*

Not necessarily. Some usage and cost from the most recent hours isn't yet attributed to a known product, and it appears as `product: null` when a report is grouped by `product`. That recent activity has no user either, so `user_cost_report` and `user_usage_report` both omit it.

A later data refresh fills in the product, plus the user if there is one. Your evening figures can therefore be short for the latest hours. Request those days again afterwards, and overwrite the stored rows instead of merging so that nothing is counted twice.